**I just opened a small online shop and I keep hearing I need a "welcome series" and reminders for people who leave stuff in their cart. Can Poptin's Email Marketing Skills - Automations.app plugin help me with that, or is it only for writing newsletters?**

It does more than newsletters. The skills in Email Marketing Skills - Automations.app, a plugin in the Claude marketplace, map three kinds of email flows: welcome flows, abandoned cart flows and win-back flows. The first two match what you describe. On the writing side, the skills draft both newsletters and promotions. They also group subscribers by behavior.